# Questions and answers: conversation content in Claude Desktop on 3P

Claude Desktop on third-party (3P) runs Claude Desktop against an inference provider that the organization configures.

**Where does the app send prompts, responses, files, and tool outputs?**
They go only to the configured inference endpoint, and the app stores them only on the local machine.

**Is there an exception?**
SSH remote sessions add another machine. When they are enabled, Claude Code runs those sessions on a remote host. That host receives the same content, sends it to your endpoint, and stores it.

**Does this mean that Anthropic never receives conversations?**
No, because handling at the endpoint depends on the provider. Conversations are sent to Anthropic on the Claude API, Claude Platform on AWS, and Claude Models on Google Cloud (Anthropic managed). On Microsoft Foundry, Anthropic operates the Claude models, with residency determined by the Foundry deployment type. On Amazon Bedrock and Google Cloud's Agent Platform, the cloud provider does the processing, in the regions that the configuration allows.

**What limits the tools that Claude runs?**
In tasks, three boundaries apply. Shell commands run inside a hardened virtual machine (VM), files are reachable only within the allowed folders, and web fetches are scoped to the egress allowlist. The code execution sandbox is a local VM identical to the one in standard Claude Desktop.

**Where are the threat model and controls described in depth?**
Anthropic's Trust Center holds two documents. The Claude Cowork Desktop Security Architecture Overview, available by requesting access, covers the threat model, sandbox boundaries, and data flows. The Claude Desktop Security Overview (Third-party platforms) covers the architecture, telemetry, and controls specific to Claude Desktop on 3P.